An admin who wants Claude in Slack to reach a server over SSH can't get there by adding the server's hostname as a domain entry in a Claude Tag bundle. The limit is the protocol rather than the hostname. Domain entries govern traffic passing through a proxy that handles HTTP and HTTPS alone, and SSH, like other non-HTTP protocols, can't pass it. That proxy is Agent Proxy.